Technicians at an elevator repair firm paste work orders from an in-house system into an agent chat, then type the results back by hand. The system answers only on the company network.

Model Context Protocol (MCP) servers replace that copying. An MCP server gives agents tools for working in another system, such as an issue tracker. With self-hosted Claude Managed Agents, they fit two cases: reading or updating data in a service your team uses, and using internal tools reachable only from your network.

The self-hosted server connects to MCP servers from inside the network, so no MCP tunnel is needed. It connects only to hosts on an allowlist, which starts empty. The firm adds the exact hostname to `mcp.allowed_hostnames`, applies the change, and attaches the URL with the MCP connector. A name resolving only to private addresses needs extra configuration, because the default is public addresses only.